`/context` is the Claude Code command that shows everything occupying the context window in the current session. Its output is grouped by category: system prompt, system tools, MCP tools, custom subagents along with the source each one loaded from, memory files, skills, and conversation messages. Run it first when debugging a configuration, because it confirms whether your `CLAUDE.md`, rules or skill descriptions are present at all.

```
/context
```